Ahead of launch, the maker of a job-search assistant is writing the opt-in screen. She needs to know whose traffic career sites will see when Claude browses for a user, and how page content gets to Anthropic.

Both answers follow from how the browser use tool (`browser_toolset_20260801` on the Claude API) works: the browser runs in her environment. Sites that Claude visits see the network identity of her executor, the application code that performs Claude's browser calls. Page content reaches the API only as the tool results her application returns.

The opt-in screen itself is part of the recommended practice. End users should be informed of the relevant risks, such as pages containing text written to manipulate Claude, and should give their consent before browser use is enabled in the product.